**Q: "Multiplayer AI" – meaning what?**

It describes a way for a team to work with AI. In multiplayer AI, the humans and the AI agents on a team work side by side in a shared space, with shared context. The term is used in Claude Academy's course "Building effective human-agent teams," where it is contrasted with single-player AI, the arrangement in which each person uses AI on their own. Single-player AI speeds up an individual but can silo information from teammates. In the multiplayer arrangement, a request such as updating the calendar is visible to every human and every agent in the shared space.